Car owners chat with a repair-shop assistant over several days, and the developer keeps each conversation on a message thread. A customer's question about a fuel leak is refused, and the backup model listed in the request never steps in.

The assistant relies on server-side fallback, the Claude API beta (header `server-side-fallback-2026-07-01`) that retries a refused request on a model from `fallbacks`. On a message thread, the API might skip a fallback model, which can leave the response as a refusal. This is a possibility, not a rule for every threaded request, so the developer first reads `stop_details` and `usage.iterations` to see which models ran.

To reach the skipped model, he sends the full conversation in a request that doesn't use a thread. That request can fall back to the model that was passed over.